`mcp-client-2025-04-04` is the beta header of an earlier version of Claude's MCP connector, the Messages API feature that connects to remote Model Context Protocol (MCP) servers without a separate MCP client. This version is deprecated, and its migration target is `mcp-client-2025-11-20`. Under the old header, each `mcp_servers` entry carried its own tool settings in a `tool_configuration` object:

```json
{
  "mcp_servers": [
    {
      "type": "url",
      "url": "https://example-server.modelcontextprotocol.io/sse",
      "name": "example-mcp",
      "authorization_token": "YOUR_TOKEN",
      "tool_configuration": {
        "enabled": true,
        "allowed_tools": ["example_tool_1", "example_tool_2"]
      }
    }
  ]
}
```